Before shutting down a crossword-hint feature for good, a puzzle-app developer starts copying its old usage numbers into a spreadsheet by hand, afraid that they will vanish along with the project. She also maintains a script that counts the company's API keys and assumes the feature's keys will drop out of it.

Neither assumption matches Claude Platform. Archiving a workspace deactivates it and keeps its historical data for reporting. In the Claude Console, she opens the workspace's **More actions** menu (three dots) and selects **Archive workspace**. The step can't be undone, and it archives the Developer API keys created for that workspace within seconds.

Her counting script does need a change. The Admin API goes on listing the keys of an archived workspace, marked as archived, so a count of live keys has to skip entries with that mark.